**Plan: Claude runs an analysis in the code execution tool, then its script POSTs the results to our webhook. Any problem?**

The POST will never leave the sandbox. Internet access is completely disabled in the container used by the Claude API's code execution tool, and no outbound network requests are allowed. This is a security measure, and it comes with two others: the container is fully isolated from the host system and from other containers, and file access is limited to the workspace directory.

To get results out, have Claude copy the file into `$OUTPUT_DIR`, the directory whose top-level files are captured after each Bash command. The result lists a `file_id` for each one. Your own application can retrieve the file through the Files API and call the webhook itself.